A subtitle-timing tool has been pinned to claude-opus-4-6 for a while, with a side job running on claude-haiku-4-5-20251001. The maintainer wants timestamps to arrive in the declared types and wonders if that forces an upgrade.

It doesn't. Strict tool use in the Claude API, turned on with `"strict": true` at the top level of a tool definition, supports both models. The supported Opus, Sonnet and Haiku models are:

- Opus: claude-opus-5-6, claude-opus-5-5, claude-opus-5, claude-opus-4-8, claude-opus-4-7, claude-opus-4-6, claude-opus-4-5-20251101
- Sonnet: claude-sonnet-5-6, claude-sonnet-5-5, claude-sonnet-5, claude-sonnet-4-6
- Haiku: claude-haiku-5-5, claude-haiku-4-5-20251001

The maintainer can add the flag and keep both model IDs. Because Claude 5.5 and earlier models have separate structured outputs guidance, that guidance is worth reading for these two. Inputs follow `input_schema` when the stop reason is `tool_use`.